A 68% OEE (the equipment measure made up of availability, performance and quality) prompts one conversation if last week's figure was 61% and another if it was 74%. That example supports the position that trend beats snapshot. OEE alone is still not enough, because a week-over-week comparison limited to it misses the number a plant manager looks at first. Both points come from `daily-production-report`, the morning report skill in Anthropic's Claude for Manufacturing plugin.